A developer tools lead wants instant suggestions while people type and deeper help when they ask hard questions, and he is unsure whether one model should do both jobs.

Palo Alto Networks split the work between two models, according to its Claude Platform case study. At the time, it used Claude 3.5 Haiku for real-time code completion and Claude 3.5 Sonnet in IDE code chat for complex tasks like architectural explanation and complex code generation, with Claude running on Google Cloud. An IDE, or integrated development environment, is the editor where developers write code. The case study says that having development, explanation and debugging tools integrated into the IDE helps maintain a developer's flow state and reduces context switching, the jumping between tools that breaks concentration.